`BigQuery:bigquery_schema` packs two pieces of information into one reference. `BigQuery` is the name of an MCP (Model Context Protocol) server, and `bigquery_schema` is a tool within that server. An Agent Skill would use it in an instruction such as:

```markdown
Use the BigQuery:bigquery_schema tool to retrieve table schemas.
```

If the Skill dropped the `BigQuery:` prefix, Claude might fail to locate the tool. That risk is greatest when multiple MCP servers are available, which is where naming the server matters most.